Yuki develops a Mac desktop app whose command-line tests call a background helper service by name. She wants her agent to run those tests without switching the sandbox off. In the Python Agent SDK, the matching option is `allowMachLookup`, a key of `SandboxNetworkConfig` under the sandbox's `network` setting. It lists the XPC/Mach service names to allow. Its type is `list[str]` and its default is `[]`.

```python
sandbox_settings = {
    "enabled": True,
    "network": {"allowMachLookup": ["com.example.helper"]},
}
```

Entries support a trailing wildcard, so if Yuki's app ships several helpers whose names begin the same way, one entry can cover them. The option is macOS only, so it is no help to her colleague who runs the agent on Linux. It applies to sandboxed Bash commands when `enabled` is `True`.